An account executive at a startup gets an email from a client who read about Anthropic's new no-retention option and asks to have it turned on. She does not know whether either company qualifies, or what to say if one does not.

To offer zero data retention with Enterprise Frontier Safeguards (EFS ZDR), announced in public beta on December 17, 2026, both the company building on Claude and its customers need to be eligible. One eligible side is not enough. Anthropic's documentation has the eligibility details, and Anthropic said that companies eligible to offer EFS ZDR will be notified with instructions on how to get started.

If the startup or the client isn't eligible yet, the startup can register interest or talk to its account team. In the meantime, the client can use Claude's most capable models in the product under the default data retention policy.